`computer_20251124` and the advisor tool are the two tools to review when moving from Claude Fable 5.1 to Claude Fable 5.2. The first is the earlier computer use tool, and Claude Fable 5.2 returns an error for it on every platform except Amazon Bedrock; the `computer_toolset_20260801` toolset replaces it. The second, in beta, requires an advisor model at least as capable as the executor model. A Claude Fable 5.2 executor accepts only Claude Fable 5.2 or Claude Mythos 5.2 as its advisor.